**Q: I'm new to MCP servers. Claude gave me a link to sign in to one, I finished in my browser, and then Claude Code asked me to confirm with "No" already highlighted. Did I do something wrong?**

No, that prompt is intended. Claude Code 2.1.353 (December 18, 2026) changed MCP sign-ins that start from a link Claude gives you. After you finish in the browser, Claude Code asks you to confirm the sign-in, and No is the choice selected to begin with. To accept, you have to move off No yourself.

Some sessions have no way to ask you that question. Those sessions are sent to the `/mcp` command instead.